A logistics company wants an agent that runs scripts to reconcile shipping manifests, and the lead engineer needs two answers before committing: can the team reach it from the platform they already buy through, and how mature is it? Claude Managed Agents fits the job, since its cloud sandboxes give the agent an isolated Linux container with languages and utilities installed.

The product's status is beta, and its beta header value is:

```
managed-agents-2026-04-01
```

Three platforms offer it: the Claude API, Claude Platform on AWS, and Claude Models on Google Cloud (Anthropic managed). It is a beta on each of the three, so choosing AWS or Google Cloud over the Claude API does not change the release status that the engineer records in the project plan.